# Cmd+F6 (Ctrl+F6 on Windows) in Claude's editors

Cmd+F6, or Ctrl+F6 on Windows, is the alternative to F6 that Claude Docs, Claude Slides, and Claude Design each accept. It exists because some browsers keep F6 for their own toolbars. In Slides and Design it moves between editor areas, and in Docs it moves from selected text to the formatting toolbar. Use it whenever F6 alone does nothing.